A document-tagging product stores each customer's own API key and uses it for overnight jobs through Message Batches. The team wants to stop holding keys and have customers pay through an approved link to their Claude organization, assuming every charge will still land on the customer.

Linked billing in Claude Platform OAuth (beta) can replace the stored key, but some features can't bill a customer: Message Batches, Claude Managed Agents, and billable code execution. After the move, you pay for those. The overnight batch jobs would therefore become the team's own cost, which is worth weighing before moving anyone off their key. One further condition matters: if Anthropic has limited your organization to billing customers, it can't use those three features at all.